**What Claude can verify before attempting an upload**

Catching a problem early is better done before a Claude video agent tries to upload its files than after. Two properties that Claude can examine at that point are the size of each file and its format. A developer makes this part of the workflow by writing it into the system prompt, next to checks on dialog placement and visual quality. The pre-upload look at sizes and formats is an example of environment inspection, Claude's observation of the environment it acts in.